Clarifying Questions is Step 1 of the per-section cycle in Stage 2 of the doc-coauthoring skill, a writing workflow for Claude in Anthropic's anthropics/skills repository. Claude announces which section it is starting and asks 5-10 specific questions about what that section should include. The questions are based on context and on that section's purpose. Claude also tells the user they can answer in shorthand or just indicate what's important to cover.